**Q: What kicks off the session on the customer side in the Zoom plugin's co-browsing example?**

A button click by the customer. In the customer support co-browsing guide of the Zoom plugin (anthropics/knowledge-work-plugins), the "Get Support Help" button has the id `start-cobrowse`. Its handler POSTs to the developer's `/cobrowse-token` endpoint with `role: 1`, the customer role, along with the case ID, a user ID and a user name. It then passes the returned token to `sessionRef.start({ sdkToken: token })`, where `sessionRef` is the session saved when the Zoom Cobrowse SDK was initialized.

```javascript
document.getElementById("start-cobrowse").addEventListener("click", async () => {
  const caseId = getCurrentCaseId();

  const response = await fetch("/cobrowse-token", {
    method: "POST",
    headers: { "Content-Type": "application/json" },
    body: JSON.stringify({
      role: 1,
      userId: "customer_" + Date.now(),
      userName: "Customer",
      caseId: caseId
    })
  });

  const { token } = await response.json();
  sessionRef.start({ sdkToken: token });
});
```